While tidying up an old laptop, a data analyst deletes a tool server he no longer uses by running `claude mcp remove` in Claude Code. The output says the server `may not have been removed`, and the line ends with `then remove the server again if it is still listed`. He wonders whether the server is gone.

Claude Code prints this wording when a remove for an MCP (Model Context Protocol) server in the `user` or `local` scope could not be confirmed, because `~/.claude.json` could not be read back afterward. The reason sits in parentheses after `to confirm the change`. Even when that reason is `the file was not found`, he should not assume the entry is gone, since the server may still be configured. Running `claude mcp get <name>` shows whether it is still listed, and if it is, he repeats the same `claude mcp remove` command.